A sales manager finds a download on a forum, posted by an anonymous account, that promises to make Claude build polished pipeline reports automatically. It looks handy, and he is about to load it into his Claude app.

The download is a skill, a directory of instructions, scripts, and resources that Claude loads to handle a task, and its origin matters. The most significant risks of using skills in Claude are two. One is prompt injection, which lets Claude be manipulated into carrying out actions the user never intended. The other is data exfiltration, where data leaks out through malicious package code or through injected prompts. For these reasons, skills should be installed only from trusted sources, and an anonymous forum post gives him no basis for trust. Skills a person uploads aren't reviewed by Anthropic, so judging the source falls to him.